**Organization Admins and Workspaces**

An organization Admin in the Claude Console automatically receives Workspace Admin permissions in all Workspaces. The Console has roles at two levels, the organization and the individual Workspace, and holding Admin at the organization level brings the Workspace Admin permissions with it everywhere in that organization.